**Gateways that run their own sign-in**

Some inference gateways handle user sign-in themselves and serve `<baseUrl>/.well-known/oauth-authorization-server`. For such a gateway, a Claude Desktop on 3P administrator should not set `inferenceGatewayOidc` at all. That key is for the other case, where an external identity provider issues the token that the gateway receives as a Bearer credential. When it is set, it pairs with `"inferenceCredentialKind": "interactive"`. Note that `inferenceGatewayOidc` is deprecated, though it remains functional with no end date.